**Platform and model in preserved-thinking scoping**

A preserved-thinking migration, which stops code from editing content that Claude's `thinking` blocks are bound to, begins by fixing two facts. The first is the platform: Claude API, Claude Platform on AWS, Amazon Bedrock, Google Cloud Vertex AI or Microsoft Foundry. Those that offer the related betas use the same names but accept them in different ways. The second is the model, because the check applies only to models with preserved thinking, such as Claude Fable 5.2, Claude Mythos 5.1 or Claude Haiku 5.5.